Connecting a feed provider that setup reported as missing works differently by product. Claude Code users add the provider's MCP either through `/mcp` or in their config. Claude Cowork users go to Settings → Connectors → Add → [provider] → sign in. Once a connector has been added after the initial setup, the follow-up step is to run `/regulatory-legal:cold-start-interview --check-integrations`. These example instructions come from the cold-start-interview skill of the regulatory-legal plugin in the anthropics/claude-for-legal repository.